**Over a million vulnerabilities found**

More than a million vulnerabilities, found by thousands of organizations: that was the tally Anthropic gave on October 21, 2026 for the months following the start of a public beta in April. The product behind the count was Claude Security, and Anthropic published the numbers in the announcement that introduced its continuous monitoring and fix tracking.